# Decision guide: where to declare MCP servers in the Claude Agent SDK for TypeScript

**Is the server built with `createSdkMcpServer()`?** Declare it in the top-level `mcpServers`. Version 0.3.327 deprecated such servers in an agent's own `mcpServers`: the SDK ignores them, gives a warning and applies the other options. The trade-off of the top-level position is that the main session gets their tools.

**Which Claude Code does the app run?** The `mcpServersDelivery` option chooses how the server list reaches Claude Code.

| Value | How the list is sent | Status |
|---|---|---|
| `'initialize'` | In the initialize request | Added in 0.3.326; needs the bundled Claude Code or newer |
| `'argv'` | On Claude Code's command line | The default at 0.3.326, deprecated in that release |

The 0.3.326 notes warned that `'initialize'` would become the default, and 0.3.333 made that breaking change. An app that starts its own Claude Code older than 2.1.326 with stdio, HTTP or SSE servers must update it or set:

```typescript
mcpServersDelivery: 'argv'
```

**Does the server run on another machine?** For most servers on other machines that are reached by hostname over https, 0.3.327 extended background retries after a drop from at most about 27 minutes to about a day. Take that into account before writing reconnect logic in the host.

**Do agent definitions carry extra data?** Keep them to values that can be sent to Claude Code. A breaking change in 0.3.327 made `query()`, `startup()` and `prewarm()` refuse options that can't be sent, for example an agent holding a BigInt or a circular field. The remedy is to fix the option that is named.